Suppose a Claude Enterprise organization wants to measure, in code, how widely its people use chat, projects, Claude Code and other Claude products. It creates an Analytics API key in claude.ai and uses that key to retrieve organization-wide figures on engagement, adoption and cost. The API that supplies those figures is the Claude Enterprise Analytics API.